An IT administrator at a game studio is writing setup steps for artists and programmers on both Macs and Windows machines. Claude Code has to reach Amazon Bedrock through the studio's LLM gateway, a proxy that holds the AWS credentials.

Three environment variables handle this: one gives the gateway's address, one stops Claude Code from signing requests with AWS credentials, and one selects Bedrock. In Bash or Zsh:

```bash
export ANTHROPIC_BEDROCK_BASE_URL=https://llm-gateway.example.com/bedrock
export CLAUDE_CODE_SKIP_BEDROCK_AUTH=1
export CLAUDE_CODE_USE_BEDROCK=1
```

PowerShell takes the `$env:NAME = "value"` form:

```powershell
$env:ANTHROPIC_BEDROCK_BASE_URL = "https://llm-gateway.example.com/bedrock"
$env:CLAUDE_CODE_SKIP_BEDROCK_AUTH = "1"
$env:CLAUDE_CODE_USE_BEDROCK = "1"
```

The administrator swaps in the studio's real gateway URL. If the gateway needs its own token, users add `ANTHROPIC_AUTH_TOKEN` and leave `AWS_BEARER_TOKEN_BEDROCK` unset. This setup applies only when the gateway team specifically named Amazon Bedrock.